**Q: Our codebase does the same thing two different ways in places. What should a code-writing agent do about that, according to plugin-dev's prompt guide?**

It should follow the most recent or explicit pattern. That rule comes from the generation agent template in system-prompt-design.md, the reference on agent system prompts in Anthropic's plugin-dev toolkit. Generation agents are those that create code, tests or documentation. Conflicting patterns are one of three edge cases in the template. With insufficient context, the agent asks the user for clarification. With complex requirements, it breaks them into smaller pieces.

```markdown
**Edge Cases:**
- Insufficient context: Ask user for clarification
- Conflicting patterns: Follow most recent/explicit pattern
- Complex requirements: Break into smaller pieces
```